Model support for fallback credit covers ten model IDs. The feature is a Claude Platform beta (header `fallback-credit-2026-07-01`) for retrying a refused request on another model without paying to cache the conversation twice. The supported IDs are:

- `claude-fable-5-2`
- `claude-mythos-5-2`
- `claude-fable-5-1`
- `claude-mythos-5-1`
- `claude-fable-5`
- `claude-opus-5-6`
- `claude-opus-5-5`
- `claude-opus-5`
- `claude-sonnet-5-6`
- `claude-sonnet-5-5`